A market news digest uses Claude to search the web and read articles. After its developer updates the tool definitions to newer versions, every call to the Azure-hosted deployment fails with `400 Bad Request`.

In Claude in Microsoft Foundry, a deployment hosted on Azure accepts only the basic versions of these two tools: `web_search_20250305` for web search and `web_fetch_20250910` for web fetch. Anything later is rejected by design, which means dynamic filtering, response inclusion, and cache bypass cannot be used with that hosting option.

The developer has two ways forward. Returning to `web_search_20250305` and `web_fetch_20250910` keeps the digest on Azure hosting. Keeping the later versions requires a Foundry deployment hosted on Anthropic, with the application passing that deployment's name in the `model` parameter.